**General App and Video SDK App in Zoom RTMS**

General App and Video SDK App are the two Zoom Marketplace app types that the partner-built Zoom plugin (anthropics/knowledge-work-plugins) contrasts in its RTMS webhooks reference. A General App, with OAuth credentials, serves RTMS streams for meetings and webinars. A Video SDK App serves RTMS for Zoom Video SDK sessions and authenticates with SDK Key/Secret credentials, which take the place of OAuth scopes for that product.